Two requests in a row are refused during one session of a home brewing coach, and both are retried on the same backup model a minute apart. The first retry shows a clear caching discount. The second shows none, although its token was redeemed, and the developer starts writing a bug report.

Nothing has to be broken. Fallback credit, in beta on Claude Platform under the header `fallback-credit-2026-07-01`, lets a refusal's credit token turn cache writes on the retry into cheaper cache reads. Redeeming a token does not promise a positive amount. The credit can be zero, and one example is a prompt that the fallback model's cache already holds. A credited retry still writes the cache, so the first retry may have left the prompt there. The app should treat a redeemed token with zero credit as a valid outcome.